**Q: What do the `Drawing` and `Aspect` lines in a claude-for-manufacturing floor layout actually record?**

`Drawing` is provenance only. Under the floor layout contract in Anthropic's claude-for-manufacturing plugin, it records the file name, the first 12 characters of the file's sha256, the date received, the machines read, the unlabeled shapes, and whether the legend was used (yes or no). `Aspect` is a number: the drawing's width divided by its height. The schematic keeps that ratio at any width. Both lines are required, and the contract's worked example fills them in like this:

```
- **Drawing:** fairview-floor-plan.png, sha256 18c963f688f7, received 2026-11-10, 7 machines read, 1 unlabeled shape, legend used no
- **Aspect:** 1.60
```